# Virtual Camera and Virtual Microphone Compared (Zoom Meeting SDK, Windows)

The Zoom plugin in the anthropics/knowledge-work-plugins repository gives C++ examples of both a virtual camera and a virtual microphone for the Zoom Windows Meeting SDK. Their structures run parallel, with different names at each point.

| | Virtual camera | Virtual microphone |
|---|---|---|
| Interface | IZoomSDKVideoSource | IZoomSDKVirtualAudioMicEvent |
| Header | `<rawdata/rawdata_video_source_helper_interface.h>` | `<rawdata/rawdata_audio_helper_interface.h>` |
| Sender type | IZoomSDKVideoSender | IZoomSDKAudioRawDataSender |
| Setup callback | onInitialize | onMicInitialize |
| Start callback | onStartSend | onMicStartSend |
| Stop callback | onStopSend | onMicStopSend |
| Teardown callback | onUninitialized | onMicUninitialized |

The camera class overrides one further callback, onPropertyChange, which brings its total to five against the microphone's four.

Both examples handle threading the same way. When the start callback fires, the class launches its send loop on a separate detached thread. When the stop callback fires, it sets a `running_` flag to false. Each loop also checks the stored sender pointer and exits once that pointer is null. The microphone version looks like this:

```cpp
void onMicStartSend() override {
    std::thread([this]() { PlayAudio(); }).detach();
}

void onMicStopSend() override {
    running_ = false;
}
```

The media handling is where they part. The camera sends whole video frames, while the microphone's `PlayAudio` function opens a WAV file in binary mode, jumps over the 44-byte header of a standard WAV with `file.seekg(44, std::ios::beg)`, and passes chunks to `audio_sender_->send(buffer.data(), bytesRead, sampleRate, ZoomSDKAudioChannel_Mono)`. ZoomSDKAudioChannel_Stereo is the alternative channel value. The audio parameters given in that call must match the WAV file being played.